Looking for session or line counts at the top level of a Claude Code Analytics API record turns up nothing, because productivity numbers are nested one level down. The object that contains them is `core_metrics`. There, distinct sessions started by the user or API key are counted in `num_sessions`, and lines added and removed by Claude Code, totaled over all files, sit under `lines_of_code`. A sample value is `{"num_sessions": 5, "lines_of_code": {"added": 1543, "removed": 892}, "commits_by_claude_code": 12, "pull_requests_by_claude_code": 2}`.